An MCP server may need a vault credential and also the signed token that says which agent is calling. Self-hosted Claude Managed Agents can send both in separate headers: the vault credential stays in `Authorization`, its usual place for an entry with no token field, and the agent identity token goes, with no `Bearer` prefix, in `Agent-Identity-Token`. You get this behavior by swapping the entry's `auth` field for `agent_token_header`:

```yaml
mcp_servers:
  - type: url
    name: tickets
    url: https://mcp-gateway.example.com/tickets
    agent_token_header:
      audience: https://mcp-gateway.example.com
```